A developer is documenting the architecture of a recipe app that asks Claude for ingredient substitutions. His template has a row for each external call and a column describing its data-handling status. He isn't sure what to write beside the ordinary call that sends a prompt and gets a reply.

That call is the Messages API, and it is eligible for zero data retention (ZDR). The eligibility covers standard API calls for generating Claude responses, on the `/v1/messages` endpoint. Restrictions apply to Covered Models, so his entry should say that as well.

A basic request in the Python SDK is such a standard call:

```python
import anthropic

message = anthropic.Anthropic().messages.create(
    model="claude-opus-5-6",
    max_tokens=1024,
    messages=[{"role": "user", "content": "What can replace buttermilk?"}],
)
```

An accurate entry for this row reads: "Messages API: ZDR eligible, with restrictions for Covered Models."